**Annotated Python: one argument, two continents**

In the Anthropic Python SDK, `AnthropicVertex` is the client class for Claude Models on Google Cloud (Google managed). Its `region` argument picks one of three endpoint types: global, multi-region or regional. This script builds a client for each multi-region endpoint and sends a message through the first.

```python
from anthropic import AnthropicVertex

us_client = AnthropicVertex(project_id="MY_PROJECT_ID", region="us")
eu_client = AnthropicVertex(project_id="MY_PROJECT_ID", region="eu")

message = us_client.messages.create(
    model="claude-opus-5-5",
    max_tokens=1024,
    messages=[{"role": "user", "content": "Name three sorting algorithms."}],
)
print(message)
```

**`region="us"` and `region="eu"`.** The first client reaches `aiplatform.us.rep.googleapis.com` and may be served by any region in the United States. The second reaches `aiplatform.eu.rep.googleapis.com` and any region in the European Union. Multi-region endpoints suit data residency within a broad geography, with better availability than a single region. A cURL version of this call would express the same choice through the host and the `locations` segment of the URL.

**`model="claude-opus-5-5"`.** This is Claude Opus 5.5, and the ID has no date suffix. The other current Opus IDs follow the same pattern: `claude-opus-5-6` (5.6), `claude-opus-5` (5), `claude-opus-4-8` (4.8), `claude-opus-4-7` (4.7) and `claude-opus-4-6` (4.6). Switching to Claude Opus 5.6 requires a project with data sharing turned on or zero data retention approved for that model. Otherwise the request fails with a 403 error.

**Price.** Both clients pay 10 percent more than `region="global"` would, because that premium applies to multi-region and regional endpoints on Claude 4.5 and later models.